The vote in Helena's Model Context Protocol (MCP) Working Group failed to draw enough people, and the decision is still open. Her first impulse as Lead is to send a quick "we're stuck, can someone help?" message to a maintainer she knows.

SEP-2149 (MCP Group Governance and Charter Template, a Final process proposal created 2025-01-15) describes a defined escalation path for this. The Lead first documents the decision, the options considered and the points of disagreement. The Lead then presents the escalation to the Core Maintainer group, the holders of that org-wide MCP contributor role, with a clear ask. Escalations should receive an initial response within 5 business days.

Helena writes up the two competing designs and where members differ, states exactly what she wants decided, and addresses it to the whole Core Maintainer group. The 5 business days cover a first response, not the final resolution.